**Router picked the retry model, token rejected**

*We have a load balancer that chooses whichever Claude model has capacity. After a refusal it forwarded the retry with the fallback credit token and got an error naming the model. Does the router need to know something?*

It does. A token from the fallback credit beta is redeemable only on a model that's a permitted fallback for that particular refusal. Any other model returns this, with `{model}` filled in:

```text
fallback_credit_token: is not valid for model `{model}`
```

Give the router two paths. It can send the retry to one of the permitted fallback models and keep the token, or it can stay with the model it chose and drop the token.